**Session trace has no custom tool runs or client spans**

If an OpenTelemetry trace of a Claude Managed Agents session shows the API's server spans and turn spans but nothing for your custom tool runs or the client side of each request, check whether SDK tracing is set up. Those spans originate in your own application, where the Anthropic SDK emits them. SDK tracing and API tracing are separate setups that can be used together. Setting up SDK tracing supplies each request's client span and the `anthropic.custom_tool_use` span.